**Plugins in chat: plan availability**

Plugins in chat is the Claude feature that lets a user install and use plugins in a chat conversation. Its release status is general availability, and Anthropic lists four plans that include it: Pro, Max, Team, and Enterprise. A subscriber on any one of those plans is covered by that general availability.